Some removals of critical paths can execute in a Claude Agent SDK session without `canUseTool`, the app's approval callback, seeing them. This occurs for some removals written in inline scripts when the sandbox's auto-allow mode is active, and the detection check itself can miss certain commands. You also have the option of turning off the critical-path removal prompt. These are the gaps in how `bypassPermissions` mode otherwise hands recognized critical-path removals to the callback.